**How the Zoom Video SDK for Web's events are grouped**

Anthropic's knowledge-work-plugins repository on GitHub includes a partner-built Zoom plugin for Claude, and one of its files is an event-handling guide for the Zoom Video SDK for Web. An event is a named notification from the SDK client, and an application subscribes to it by passing the name and a callback to `client.on()`. The guide's reference table lists 19 such events under ten categories: Session, Participant, Video, Audio, Share, Chat, Recording, Transcription, Device and Network.

The Session category holds a single event, `connection-change`, which fires when the connection state changes. The guide tells developers to handle it in every application, since it is essential for detecting disconnects.

The Participant category describes who is in the session. `user-added` announces that someone new has joined, `user-removed` that someone has left, and `user-updated` that the properties of a participant have changed. In the guide's examples the payload is an array of participants:

```javascript
client.on('user-added', (payload) => {
  payload.forEach(user => {
    console.log('Joined:', user.displayName, 'ID:', user.userId);
  });
});
```

Two categories at the end of the table concern hardware and connectivity, and each has one entry. `device-change`, under Device, fires when a device is added or removed. `network-quality-change`, under Network, fires when the quality of the network changes. It is a separate event from `connection-change`: one reports how good the network is, and the other reports the state of the connection to the session.